In his server logs, Rafael finds a long unreadable string that Zoom sent when it loaded his app. He needs to turn it into data.

That string is the encrypted `X-Zoom-App-Context` header, and the partner-built Zoom plugin in Anthropic's knowledge-work-plugins repository has a Node.js sample that decrypts it. After base64 decoding, the first 12 bytes are the IV, the last 16 bytes are the auth tag and the middle is ciphertext. The key is the SHA-256 hash of the Zoom App's client secret, the cipher is `aes-256-gcm`, and the result is parsed as JSON.

```javascript
const crypto = require('crypto');

function decryptContext(header, clientSecret) {
  const buf = Buffer.from(header, 'base64');
  const iv = buf.slice(0, 12);
  const encryptedData = buf.slice(12, buf.length - 16);
  const tag = buf.slice(buf.length - 16);

  const key = crypto.createHash('sha256')
    .update(clientSecret)
    .digest();

  const decipher = crypto.createDecipheriv('aes-256-gcm', key, iv);
  decipher.setAuthTag(tag);

  const decrypted = Buffer.concat([
    decipher.update(encryptedData),
    decipher.final()
  ]);

  return JSON.parse(decrypted.toString());
}
```